**Q: How do I stop Claude Code from pulling in my claude.ai skills and plugins?**

Set one or both of two settings to `false`. Claude Code sessions in the terminal sync the skills and plugins enabled on your claude.ai account when they are signed in with that same account, and each kind of item has its own opt-out:

- `syncClaudeAiSkills` set to `false` opts you out of syncing skills.
- `syncClaudeAiPlugins` set to `false` opts you out of syncing plugins.

Choose the setting that matches what you want to stop. For example, someone who wants no claude.ai plugins synced to Claude Code sets `syncClaudeAiPlugins` to `false`. Opting out of skills and plugins alike means setting both to `false`.